The Lattice plugin for Claude, found on the Claude marketplace, has eight tools whose names refer to reviews. Its listing says managers can draft stronger reviews without leaving the conversation in Claude. The eight review tools are:

```
get-draft-reviews
submit-review
find-reviews
get-review-cycles
get-review-context-for-reviewee
get-review-packet-for-reviewee
save-draft-review
validate-draft-review
```